Oskar, a sales operations specialist, downloaded a plugin that promised to tidy his pipeline notes. He uploaded it to Claude Cowork, and a short while later found he couldn't use it. A banner sat on the item.

His company's Enterprise plan has skill and plugin scanning enabled, and this plugin received a fail result. Fail means the scan detected malicious content. The skill or plugin is blocked, and it can't be used unless someone in the organization with the right permission allows it. Oskar's first step is to read the banner, which states the specific reason the item was flagged. That differs from a warn result, where the item stays usable after the person acknowledges a caution banner.